**Q: T-Mobile and Claude: what's the use case?**

Two goals were named in an article dated Dec 17, 2026 on Anthropic's Claude enterprise announcements page: T-Mobile was using Claude to improve how it builds technology and how it delivers better customer experiences. The article, "How T-Mobile uses Claude to reimagine the customer experience", gave the range of that work as running from launching new wireless experiences to tackling complex engineering challenges in minutes. That description, including the "in minutes" timing, is Anthropic's account of T-Mobile's use as of that date.